**Does beta status rule progress updates out of zero data retention?**

*I assumed a Claude Platform feature behind a beta header couldn't be ZDR eligible.*

That assumption doesn't hold for this feature. Progress updates, the short notes that supported models such as Claude Sonnet 5.6 write between tool calls as `thinking` blocks, are in beta (header `thinking-display-updates-2026-08-18`) and are also eligible for zero data retention (ZDR).

The eligibility has one exception attached: restrictions apply to Covered Models. Eligibility of the feature therefore doesn't settle the question for every model. Check whether the model you call is one of the Covered Models, and what the restrictions on them are, before you count on ZDR for progress updates.